Two developers at an agency are arguing about how to give their agents a personality. Kofi wants a naming consultant with no trace of a coding assistant. Hana maintains an internal coding helper and only wants to add the team's conventions to what it already does.

Both needs are handled by the `systemPrompt` option in the TypeScript Claude Agent SDK, used in two different ways. A custom `systemPrompt` replaces the default Claude Code instructions entirely. That suits Kofi, and it is how the AskUserQuestion HTML previews demo in anthropics/claude-agent-sdk-demos turns Claude into a branding assistant.

Hana should use `systemPrompt` with `append` instead, which keeps the default Claude Code instructions and adds her text to them. If she passed her conventions as a plain custom `systemPrompt`, the defaults that her coding helper relies on would be replaced.